**Reading a Redshift statement's duration, rows and query ID**

A value like `"Duration": 3141592653` means a little over three seconds, because the unit is nanoseconds. A `ResultRows` of `-1` signals a statement that has not finished yet. After an INSERT, UPDATE, CREATE or other DDL/DML statement, `HasResultSet: false` shows that no results are waiting to be fetched. For query tuning, `RedshiftQueryId` links the statement to `SYS_QUERY_HISTORY` / `STL_QUERY`. All four fields come back from `DescribeStatement`, an Amazon Redshift Data API action covered by the redshift plugin in Anthropic's claude-tag-plugins repository.